An account executive expects to revisit a saved list of companies months from now. He worries that he won't remember which rep, which campaign or which month it covered, or what counted as a deal.

The roi-attribution skill in Common Room's partner-built plugin for Claude puts that context in the name. When Claude saves attributed accounts as a segment, a named group of organizations in Common Room, it names the segment after three things: the definition (the agreed terms such as stages, opportunity types, amount, match rule and timing), the slice (for example one rep or one play) and the time window.

Claude creates the segment with `commonroom_create_segment`, using entityType `organization` and no filter. The organizations are added afterwards with `commonroom_update_object`. Before creating it, Claude shows him the name and count, checks for an existing segment of that name, and asks.